**Review Comments: "Switch Every Agent Task to Claude Haiku"**

A pull request for an automated code-maintenance tool proposes moving all three of its tasks (status replies, bug-fix edits and long migration projects) to Claude Haiku in order to cut cost and waiting time. The reviewer's comments follow.

**On status replies: approved.** Haiku is the fastest Claude model and was built for cases where response time is critical. Short replies to a waiting developer are a good match.

**On the blanket switch: changes requested.** Haiku is optimized for speed and cost efficiency rather than maximum intelligence. That is the right bargain for quick replies, but the other two tasks have different priorities.

**On bug-fix edits: use Claude Sonnet.** These edits touch a large, intricate repository, and the chief risk is breaking something that works today. Developers often praise Sonnet for making precise changes to complex codebases without damaging existing functionality. It also generates text quickly alongside its strong coding ability, so this task does not have to give up responsiveness.

**On migration projects: use Claude Opus.** A migration runs through many steps and has to satisfy several sets of requirements, mostly without a person checking in. Independent work on complex projects over extended periods is where Opus excels. For this task intelligence is the top priority and strong reasoning is required, which is the condition for choosing Opus. The team should record that it is knowingly choosing quality over speed and cost here.